The manager-report skill in the Common Room plugin reports the plays a team worked by querying `records` by `["segment"]` with `repMetrics: ["recordsActioned"]`, sorted descending with limit 10. It then runs `records` by `["segment","rep"]` with `segmentIds` for the top 3. A null segment stands for work outside any play. Adoption is measured per team with `repsActive` and `repCount` under `groupBy: []`. No per-rep grouping exists for adoption, so one rep is queried with `memberIds`.